**Creating a task from a chat command in Zoom Team Chat**

Making a new task out of a command sent to a bot takes three calls in Zoom's example, all guarded by the test `cmd.startsWith('create task')`. First, `parseTaskCommand(cmd)` produces `taskData`. Second, the data is saved:

```javascript
const task = await db.createTask(taskData);
```

Third, `sendTaskCreatedMessage(toJid, accountId, task)` sends the reply. This sequence is the create branch of the CRUD (create, read, update, delete) pattern in task-manager-sample, which the Zoom plugin's Team Chat samples reference shows running under the `bot_notification` event.